**New to the Claude API here. With the `anthropic` Python SDK 1.x, how do I stream a response and still end up with my Pydantic object?**

Open the `client.messages.stream()` helper in a `with` block and pass your class as `output_format`. Here the Pydantic model is called `Order`:

```python
with client.messages.stream(..., output_format=Order) as stream:
    message = stream.get_final_message()
if message.stop_reason != "end_turn":
    raise RuntimeError(f"No structured output: {message.stop_reason}")
order = message.parsed_output
```

`stream.get_final_message()` gives you the final message. Its `stop_reason` records why the response ended. Treat any value other than `"end_turn"` as having no structured output and raise an error. After that check passes, read your object from `message.parsed_output`. Pass the class itself, because the helper raises `TypeError` in 1.x when `output_format` is a raw dict.